Giving Claude a sandbox for shell commands and files takes one extra entry in the `tools` array of a Messages API request. That entry has two fields: a `type` that carries the tool version and a `name` set to `code_execution`. Together they enable the code execution tool. Each supported model accepts all three current versions, which are `code_execution_20250825`, `code_execution_20260120` and `code_execution_20260521`. The Python example below uses the first version with `claude-opus-5-6`.

```python
import anthropic

client = anthropic.Anthropic()

response = client.messages.create(
    model="claude-opus-5-6",
    max_tokens=4096,
    messages=[{"role": "user", "content": "Run code to list the primes below 500"}],
    tools=[{"type": "code_execution_20250825", "name": "code_execution"}],
)
```